Sam has two weeks to test a Claude-powered FAQ assistant before launch. His current plan is fifteen questions, each scored carefully by a senior colleague, and he wonders whether that is the best use of the time.

He is building an eval set, a collection of test cases for measuring how well the assistant performs. A reference answer in the July 2024 Claude Cookbook guide to retrieval augmented generation (RAG) favored volume: a larger number of test cases with automated grading is better than fewer test cases with high-quality human grading. The guide's own recorded end-to-end evaluation ran 100 questions, with Claude 3.5 Sonnet as judge marking each generated answer true or false against a reference answer.

Sam should therefore put the two weeks into writing many more questions with reference answers and grading them automatically, in place of the fifteen hand-scored cases.